**The `status` query parameter of List Review Cases**

`status` narrows the results of the Claude API's beta List Review Cases endpoint (`GET /v1/compliance/review/cases`) to a single state. The value `open` selects compliance review cases that Anthropic is waiting for a response to. The value `closed` selects cases that Anthropic has stopped waiting on. When the parameter is absent, the response mixes both kinds.

```bash
curl 'https://api.anthropic.com/v1/compliance/review/cases?status=closed' \
    -H 'anthropic-version: 2026-10-21' \
    -H "Authorization: Bearer $ANTHROPIC_API_KEY"
```